**Q: I've run plenty of crypto books, and cost basis is usually where bad data shows up. Does the TRES Finance onboarding flow in Claude Code just start the calculation and move on?**

No, a review is part of the step. During Step 5 (Cost Basis), the TRES Finance plugin's `tres-onboarding` skill tells Claude to review any financial issues that surface. It gives two examples: negative balances and missing fiat prices. Those issues come from `tres-cost-basis`, the skill invoked at Step 5, which triggers the calculation and surfaces per-asset results together with the financial issues. As with every step in this onboarding flow, Claude is also told to summarize briefly what was accomplished and ask whether you are ready to move on.